Anthropic's Python effort sweep tries one prompt at each effort level, where effort sets the tokens that Claude spends on a response. It builds a client, loops through five level names, reads `time.monotonic()` before and after each call, and prints three measurements per level: output tokens, thinking tokens and seconds. Any level that the model lacks comes out of the tuple.

```python
client = anthropic.Anthropic()

prompt = (
    "A team of 6 engineers runs a monolith with 40 deploys a "
    "week. Should they split it into microservices? Give a "
    "recommendation in under 200 words."
)

for effort in ("low", "medium", "high", "xhigh", "max"):
    started = time.monotonic()
    response = client.messages.create(
        model="claude-opus-5-6",
        max_tokens=16000,
        output_config={"effort": effort},
        messages=[{"role": "user", "content": prompt}],
    )
    seconds = time.monotonic() - started
    details = response.usage.output_tokens_details
    thinking = details.thinking_tokens if details else 0
    output = response.usage.output_tokens
    print(f"{effort}: {output} output, {thinking} thinking, {seconds:.1f}s")
```